**Federated agent access page (Claude Tag)**

The **Federated agent access** page, at claude.ai/admin-settings/claude-tag/federated-cloud-access, sits under **Claude Tag** in the admin settings sidebar. Its **Cloud roles** section is where AWS roles are connected so that Claude can sign in to them. Only an organization Owner, or an admin with full Claude Tag management permission, can connect a role. When a different person manages the AWS account, hand that person the console values and the trust policy so they can set up the AWS side.